**Why keep the output of the pause statement?**

*Our runbook for restoring self-hosted Claude Managed Agents says to run an `UPDATE` on `deployments` and save what it prints. What's that about?*

That statement pauses scheduled deployments, and it's needed when the backup was taken on 0.20.0 or later. After a restore, scheduled deployments run on the schedules stored in the backup, including ones somebody archived, paused or edited afterward. Run it on the restored database before any server starts:

```sql
UPDATE deployments SET paused = TRUE, next_run_at = NULL
  WHERE archived_at IS NULL AND NOT paused RETURNING id;
```

`RETURNING id` prints the ID of each deployment the statement paused, so the saved output is your record of which ones you changed. Backups from earlier releases skip this step.